# Runbook: monitoring an agent with Claude Agent SDK hooks

This runbook pairs operational signals with hook events, the points at which the Claude Agent SDK runs an application's callbacks. Only `Notification` and `Stop` below exist in both SDKs. The others require TypeScript.

**Signal: the agent reports its status.** Register `Notification`, which fires on agent status messages. Forward the updates to Slack or PagerDuty.

**Signal: execution stopped.** Register `Stop` and save session state before exit.

**Signal: an API error ended the turn.** Register `StopFailure`. It fires when the turn finishes with an API error instead of a normal stop, so failure logs and alerts go here.

**Signal: the turn was interrupted.** Register `Interrupt`. It fires when an interrupt ends the main conversation's turn, and the callback can log where the interrupt came from and why.

**Signal: auto mode refused a tool call.** Register `PermissionDenied`. It covers auto mode denials both with and without a classifier verdict. Logging works for either kind. Telling the model that it may retry doesn't always take effect, because Claude Code disregards `retry: true` on denials that carry no verdict.

**Signal: the model changed.** Two events apply, and they differ in timing and coverage.

- `PreModelSwitch` fires on a requested switch before it happens and can block it, for example to keep the session off a specific model.
- `PostModelSwitch` fires when the session's model changes, and an automatic fallback counts as a change. It can give Claude guidance specific to the new model.

To notice automatic fallbacks, watch `PostModelSwitch`, since its trigger includes them.